**`$.store.get` and `$.store.set` in a Claude Code mod**

`$.store` is a key-value store for a Claude Code mod. A mod is a kind of plugin, and Claude Code saves its store as a JSON file of the plugin's own under `~/.claude/plugins/store/`. `$.store.set(key, value)` accepts any JSON value. `$.store.get(key)` resolves to the stored value, or to `undefined` when there is none.

```javascript
await $.store.set('notes', ['buy milk', 'call bob'])
const notes = await $.store.get('notes')
```

This JavaScript saves an array under the key `notes` and reads it back.